**Q: Restricted meetings in Minutes Conversation Memory: can a connected agent see them?**

A: By default, no. When an AI agent queries your meetings through Minutes Conversation Memory, the local meeting-memory plugin in the Claude marketplace, restricted meetings are excluded from the results. Explicit access is possible, and the plugin's listing names three requirements for it:

1. a trusted launch policy,
2. a per-call request, and
3. a durable audit record.

All three are required together. A trusted launch policy does not open restricted meetings by itself, because access must also be requested per call and a durable audit record must be kept.